**`stop_reason` on `session.status_idle`**

The `stop_reason` field of a `session.status_idle` event in Claude Managed Agents (beta, `managed-agents-2026-04-01`) is an object with a `type`, such as `{"type":"end_turn"}`.

```
event: session.status_idle
data: {"type":"session.status_idle","id":"sevt_...","stop_reason":{"type":"end_turn"},"processed_at":"..."}
```

A client should not treat `requires_action` as completion. On `requires_action` the agent still has work left, and the session is waiting for the client either to confirm a paused tool call (`user.tool_confirmation`) or to supply a custom tool's result (`user.custom_tool_result`).